An orchard cooperative runs its harvest-planning agent on machines in its own packing shed and pays for Claude through AWS. Two things break in the first week: sessions meant to remember last season's picking notes never start, and the shed's workers can't sign in with the key copied from an earlier setup.

Both failures come from restrictions on self-hosted Managed Agents environments on Claude Platform on AWS, the Anthropic-operated service with AWS IAM access control and AWS Marketplace billing. First, a session on a self-hosted environment cannot attach a memory store, and the attempt is rejected at session create. Cloud environments attach memory stores as usual, so sessions needing one belong there. Second, Console-generated environment keys don't work against the AWS endpoint. Self-hosted workers authenticate with IAM/SigV4 or an AWS-Console API key, plus the `AnthropicSelfHostedEnvironmentAccess` managed policy.